A freelance developer saw `skills path couldn't be checked` in Claude Code, traced it to a symlink that pointed at itself, and replaced the link with a real folder. Back in her open session, the plugin's skills are still missing, and she starts to doubt the repair.

One step remains. After fixing a plugin path that Claude Code couldn't check, she runs this command in the session:

```text
/reload-plugins
```

Restarting Claude Code is the alternative. Either action loads the plugin or component that was skipped. The same final step follows the other repairs for this error, such as remounting a broken or stale network share after `EIO` or `ESTALE`, or restoring execute permission on the directories above the path after `EACCES`.